**How many screens am I in for?**

*Never touched AWS KMS before. Can someone outline the Create key wizard start to finish for a Claude Platform on AWS CMEK key?*

There are six screens for a customer-managed encryption key (CMEK). In the KMS console, switch to the key's region, open **Customer managed keys**, and click **Create key**:

1. **Configure key:** symmetric, encrypt and decrypt, KMS origin, single-Region.
2. **Add labels:** enter an **Alias**, such as `anthropic-cmek`.
3. **Define key administrative permissions:** select nobody.
4. **Define key usage permissions:** select nobody, and add no other AWS accounts.
5. **Edit key policy:** click **Edit** and replace the whole policy with yours.
6. **Review:** click **Finish**.

Then open the new key under **Customer managed keys** and copy its ARN for whoever adds the key in the Claude Console.